**Evidence that debug-zoom-integration asks for**

debug-zoom-integration, the skill for failing implementations in the partner-built Zoom plugin for Claude (anthropics/knowledge-work-plugins), tells Claude to request five kinds of evidence from the user:

- the exact error text
- the platform and SDK/runtime
- a relevant request or payload sample
- what worked versus what failed
- whether the issue is reproducible or intermittent

These five items appear in the skill under the heading "Evidence To Request".